Last week a data scientist had exactly the Claude features his team's custom role allowed. Today those permissions seem to have stopped applying, and the admin finds nothing in the audit log. Their Claude Enterprise organization uses SCIM directory sync and recently enabled group mappings.

In that setup, each member's role is set by the IdP (identity provider) group-to-role mapping and managed by the sync, not by the Members page. A "Custom" role set before group mappings were enabled, or set another way, works until the next full sync. It is then recalculated and reverts to the mapped role, and the reversion isn't recorded in the audit log.

Resetting the role by hand would only last until the next full sync. The admin instead adds him to an IdP group mapped to the "Custom" role in Organization settings > Organization and access, then runs a sync.